# Briefing: Claude Motion Availability on Team and Enterprise Plans

**Audience:** organizations that use Claude on a Team or Enterprise plan.

**What changed.** Anthropic announced in the Claude changelog that Claude Motion is out of beta. It is now generally available, and the two plans named in the announcement are Team and Enterprise.

**What the feature does.** With Claude Motion, people supply their own charts, text, shapes, and images, and Claude turns that content into animations. The changelog categorizes it under Artifacts, a feature of the Claude product.

**Date for Enterprise organizations.** According to the Claude changelog, Claude Motion turns on by default on January 6 on Enterprise plans. That default carries three conditions, and all of them apply together:

1. The organization is on an Enterprise plan.
2. The organization is eligible.
3. The organization hasn't chosen a setting for Claude Motion.

An Enterprise organization that has already chosen a setting falls outside the group that the January 6 default covers. The changelog attaches this date to Enterprise plans specifically, so the date is a separate matter from general availability, which covers Team and Enterprise plans alike.

**Where to start.** Anthropic's changelog entry points readers to the Help Center for getting started with Claude Motion.